A nurse who has gone back to university part-time is carrying three courses at once, and she would like help from Claude that relates to her real coursework. She wonders whether anything in Claude's plugin marketplace on claude.com is built for that. Studytote is listed there. According to its listing, the plugin covers homework, assignments and exams from a learner's own courses, and it also offers flashcards, quizzes, exam prep and study plans. The listing names its audience as university and adult learners aged 18+, which includes a working adult like her. To get it, she opens https://claude.com/marketplace/plugins/studytote and uses the "Add to Claude" link on that page.